**Which browser data can an agent trust?**

A tab title or a download name can look like harmless metadata, yet it comes from the page, as do console and network entries, screenshots, and the page's text. None of these values should be trusted. The rule covers anything a page returns, and it holds for agents built on the browser use tool with the beta browser toolset in the Python or TypeScript Claude SDK.